**`CLAUDE_CODE_MAX_MCP_DESCRIPTION_LENGTH` in Claude Code**

`CLAUDE_CODE_MAX_MCP_DESCRIPTION_LENGTH` is an environment variable, available in Claude Code v2.1.280 or later, that takes a number of characters. Claude Code normally cuts text from MCP (Model Context Protocol) servers at two points: 4,096 characters for server instructions and for descriptions of tools loaded upfront, and 16,384 characters for descriptions of tools loaded on demand through tool search. The variable replaces both limits with the single number you give. Setting `8192` therefore raises the first limit and lowers the second. Text from some Anthropic-hosted servers at `api.anthropic.com` isn't cut by it.

```bash
CLAUDE_CODE_MAX_MCP_DESCRIPTION_LENGTH=8192 claude
```